**Plugin shares in the Claude API**

The Claude API's organization endpoints include a resource for Plugin shares. A share is something that the owner of a member-owned Plugin has given, and the API represents each one as a `PluginShare` object. One object corresponds to one share.

A share can have one of three kinds of recipient:

- every member of the organization
- an RBAC Group
- one member

Two properties of the object shape how a program works with it. First, shares are read-only in this API, so a client can look at the shares that an owner has given but does not create, change or remove them here. Second, a share has no ID of its own. The identifier that a client supplies in order to see shares belongs to the Plugin, and it goes in the path of the List Plugin Shares request:

```
GET /v1/organizations/plugins/{plugin_id}/shares
```

The giver of a share is identified through the Plugin as well. The member who gave the share is the Plugin's `owner`, which means that the answer to "who granted this?" comes from the Plugin that the share belongs to.

List Plugin Shares returns the shares with the most recently granted first. The opening entry is therefore the owner's latest grant, and earlier grants follow it.